**Pointing the `ant` CLI at Amazon Bedrock**

To route an `ant messages create` call to Claude on Amazon Bedrock's `bedrock-runtime` endpoint, give the latest version of the `ant` CLI a Bedrock region, and leave higher-priority settings such as an `ant` profile or `ANTHROPIC_API_KEY` unset. There are two ways to supply the region: pass the `--bedrock-region` flag, or set the `ANTHROPIC_BEDROCK_REGION` environment variable. This example takes the second route and calls Claude Opus 5.6, a model with a data retention requirement to meet beforehand:

```bash
ANTHROPIC_BEDROCK_REGION=us-west-2 ant messages create \
  --model global.anthropic.claude-opus-5-6 \
  --max-tokens 1024 \
  --message '{role: user, content: "Hello, world"}'
```